# Lab Exercise: Grade Four Custom Agent Skill Bundles

Each bundle below is meant to be uploaded to the Claude API as a custom Agent Skill, a directory of instructions, scripts and resources described by a `SKILL.md` file. Decide whether each one meets the requirements, then check the answers.

**Bundle A.** The folder `financial_skill/` holds `SKILL.md` and a helper script. It is archived with `zip -r financial_skill.zip financial_skill/`.

**Bundle B.** The only `SKILL.md` is at `project/skills/tax/SKILL.md`, and all of `project/` is zipped.

**Bundle C.** The archive measures 12 MB and expands to 41 MB.

**Bundle D.** The frontmatter reads:

```yaml
---
name: Claude_Tax_Helper
description: ""
---
```

## Answers

**A meets the layout rule.** `SKILL.md` may be at the upload root or at the top of a single enclosing folder, and here it tops the one folder.

**B does not.** The file is three folders deep, which is neither permitted location.

**C is too large.** The total must be under 30 MB measured uncompressed, so the 12 MB archive size does not help.

**D breaks several rules.** A `name` is limited to lowercase letters, numbers and hyphens, at most 64 characters, without XML tags and without the reserved words `anthropic` or `claude`. A `description` must have content, up to 1,024 characters, also free of XML tags. A `name` of `tax-helper` with a real description would pass.

## Follow-up: must bundle A be zipped?

No. Individual file objects are accepted as well as a zip archive, and a whole directory can be sent with `files_from_dir()` in the Python SDK, `Upload::from_dir()` in the Rust SDK, or `ant apply` in the CLI. Each file is identified by the file name attached to it, supplied through the `;filename=` suffix in cURL or through the file name arguments in the SDKs.